**Two Claude Code hooks disagree about a tool call. Who wins?**

One of my hooks approves a command and a teammate's hook says to ask first. I figured whichever finishes last decides.

**Answer:** Timing plays no part in it. Assuming both are `PreToolUse` hooks, the kind Claude Code runs before a tool call executes, conflicting permission decisions for the same call resolve to the most restrictive one. From strongest to weakest, the order is:

1. `deny`
2. `defer`
3. `ask`
4. `allow`

In your case the teammate's `ask` outranks your `allow`. Should a third hook return `deny` for that call, it would beat both of them, and an `allow` can only take effect when no other hook returns one of the three stricter decisions.